**Trying a model change without touching the live agent**

To learn whether a new model suits your workload on Claude Managed Agents (beta), put typical tasks through two agents and see how results, cost and latency differ. One is the current agent. The other gets the new model, your selected model settings, your selected advisor model and revised prompts. Draft those revisions to the system prompt, skills and messages using the new model's prompting guide. All of this precedes the real update, and the second agent is simply a copy of the first.